A developer of a game-dialogue writing tool on Claude Fable 5.2 is puzzled: an edited conversation gets a 400 when sent live, but the same conversation comes back without complaint from a bulk offline job.

The live failure is the history-editing check, which rejects a `thinking` block whose system prompt, tool list or earlier messages have since changed. The Message Batches API handles that check differently. When `prefix_mismatch_behavior` is unset, it drops the failing blocks instead of failing the item, or on some models can let them through. A clean batch result therefore doesn't show that the history was intact.

An item ends as `errored` for this check only when `"error"` is set. To surface the bad conversations, each request includes the field below, under the beta `thinking-binding-controls-2026-08-01`:

```json
{"thinking": {"type": "adaptive", "block_binding": {"prefix_mismatch_behavior": "error"}}}
```